# Decision guide: four choices for Claude Code on Claude Platform on AWS

Claude Platform on AWS is the Anthropic-operated Claude API with AWS authentication, IAM access control and AWS Marketplace billing. Four settings depend on your situation.

**Alias or full model ID?** An alias such as `opus` points to the default that Claude Code has built in for this provider, and that default may be older than the newest release. Use a full ID when you need a particular version. The IDs match the direct Claude API's, for example `claude-sonnet-5`.

**One cache lifetime or two?** Prompt caching runs automatically with a 5-minute TTL (time to live). `ENABLE_PROMPT_CACHING_1H=1` asks for one hour, and 1-hour cache writes cost more. If one value doesn't suit all traffic, choose the TTL yourself. Claude Code allows one TTL for the main conversation and a different one for the requests it makes outside that conversation.

**AWS credentials or a workspace API key?** SigV4 signs requests with your AWS credentials. A key in `ANTHROPIC_AWS_API_KEY` takes precedence over SigV4 whenever it is set, and it requires the principal using it to hold `aws-external-anthropic:CallWithBearerToken`. Stale keys are regenerated in the AWS Console under **Claude Platform on AWS → API keys**. Unsetting the variable brings the AWS credentials back into use.

**Who signs when a gateway is involved?** If your gateway signs requests itself, turn off signing in Claude Code:

```bash
export CLAUDE_CODE_SKIP_ANTHROPIC_AWS_AUTH=1
export ANTHROPIC_AWS_BASE_URL=https://anthropic-proxy.example.com
```

Requests then leave Claude Code unsigned, and the gateway attaches SigV4 headers on the way to AWS. `CLAUDE_CODE_USE_ANTHROPIC_AWS=1` and `ANTHROPIC_AWS_WORKSPACE_ID` remain part of this setup. Put any token that the gateway itself requires in `ANTHROPIC_AUTH_TOKEN`.